The dsar-response skill of Anthropic's privacy-legal plugin loads its house process from the `## DSAR process` section of `~/.claude/plugins/config/claude-for-legal/privacy-legal/CLAUDE.md`. Four things are kept there: the systems list (every place user data lives), the identity verification method, the response SLA, and who handles routine requests versus who gets escalated. If the systems list is empty or stale, Claude is told to flag it, since a complete Data Subject Access Request (DSAR) response requires knowing where to look.